**Design note: keeping specs current and consistent across a team with Claude Cowork**

**Context.** A design team has two separate problems with its specs. A spec goes out of date as soon as someone replies in the project channel, and specs written by different designers are laid out differently.

**Foundation.** The team uses the Design plugin for Claude Cowork, which spans design work from exploration to pixel-perfect specs: critique, design system management, UX writing, accessibility audits, research synthesis and dev handoff. This note concerns handoff, through a version of the plugin's `/design-handoff` skill that one designer has customized.

**Decision 1: publish each spec as an artifact.** An artifact gives a cross-functional team a single link to the spec. The owner asks Claude:

```
Publish that spec as an artifact for the squad. Keep a "decisions changed since last version" section at the top.
```

The section at the top shows returning readers what moved. Refreshing the artifact means re-running the skill or scheduling it to run, so each project owner picks one of the two.

**Decision 2: share the customized skill.** The edited `/design-handoff` carries three things from its owner: the section order, the decision-log format and the contradiction flags. When teammates receive it, each designer writes specs in the same way.

**Expected effect.** The squad reads from one link per project, and reviewers know exactly where to look no matter which designer owns the work.